**Worked example: a long-running fix with Claude Tag**

Priya wants Claude to repair a failing test suite through Claude Tag, where Claude is tagged in Slack. The channel has access to the repository and to CI. She expects the job to run for a while, so she writes:

```text
@Claude fix the failing tests in the thread linked above. Done when CI is green. Push the branch and open a draft PR as you go, and attach the test output and the diff when you finish.
```

**The end condition.** "Done when CI is green" is an objective check, so Claude can close the thread on its own. Other wordings would have left the closing to Priya. "Draft the status memo and post it here for approval" ends with her one click on a prepared result, and "Research approaches A and B and recommend one" ends with her one-word choice.

**The durable deliverable.** For long-running work, getting the deliverable somewhere durable is part of the definition of done. Priya asks for a pushed branch and a draft pull request along the way. For a report, the equivalent would be posting the file to the thread.

**The proof.** Since Claude closes this task itself, she asks for evidence. Test output and a diff suit code, while a source link or a chart suits other work. With the proof attached, she can confirm the result without going through every step that Claude took.

**The follow-up.** Later she has a question about one of the fixes and asks it in the same thread. Each thread runs its own session, which carries the whole conversation into every reply, so Claude already has the context.